**`screenshot` (Claude Messages API browser toolset)**

`screenshot` is the action in the Claude Messages API browser toolset that captures the current browser viewport. Its input type, `BrowserScreenshotInput`, has a single field, `tab_id`, which is an optional string or null. No region, target or other argument is part of the input, so an empty object is a complete input for this action:

```json
{}
```